**Finding a bucket's ID after losing the note**

The colleague who registered a property-management firm's cloud buckets with Anthropic has left, and nobody saved the IDs. A developer scripting the firm's Claude tenant-messaging setup needs to see everything that was registered.

The Admin API lists an organization's customer-owned storage buckets for Enterprise Frontier Safeguards (EFS, in beta). Each entry is an External Storage, which is Anthropic's record of a bucket, not the bucket itself:

```
GET /v1/organizations/external_storage
```

Results come newest first, 20 per page, so a bucket registered long ago may not be on the first page. Pass `?limit=` to get up to 1,000 per page. To move on to the next page, take `next_page` from the response and send it as `?page=`. Anthropic limits the number of buckets, so talk to your account team before adding more than one.